A lab manager is about to recommend a dataset search add-on for Claude to her team. One scientist uses Claude on a consumer account and another on a commercial account, and both ask how their data will be processed once it is connected.

The add-on is the Synapse.org plugin, and its Claude marketplace listing directs people to Anthropic's own policies. It asks anyone using an MCP server with Claude to "review Anthropic's data handling policies to understand how your data is processed." Those policies are published separately for the two kinds of account:

- Consumer accounts: https://privacy.claude.com/en/collections/10672565-data-handling-retention
- Commercial accounts: https://privacy.claude.com/en/collections/10672411-data-handling-retention

Because the listing gives a different link for each account type, she sends each scientist the one that matches the account they use and asks them to read it before searching Synapse through Claude.